A client that keeps a local copy of a Claude Managed Agents (beta) session should merge update notifications into that copy instead of overwriting it, because unchanged fields are left out of them. The notification comes once an update request has altered one field or more, and the alterations take effect on the next turn. Its event type is `session.updated`.